**Our marketplace is named `org`, and validation only showed a warning. Safe to ignore if some teammates use Claude Desktop?**

Don't ignore it. Claude Desktop reserves the marketplace names `org`, `org-provisioned`, and `unknown`, and it rejects a marketplace that uses one. Claude Code's `claude plugin validate` reports this only as a Warning: `Marketplace name "x" is reserved in Claude Desktop`.

Claude Desktop has format rules as well. Marketplace and plugin names in `marketplace.json` may contain letters, digits, `.`, `_` and `-`, must start with an alphanumeric character, and can be at most 128 characters long. A bad marketplace name gets the whole marketplace rejected, while a bad plugin name makes Claude Desktop drop just that entry. Both appear as Warnings saying the name `is not accepted by Claude Desktop`.